**Do I have to rewrite my schemas by hand for batches?**

*Long-time user of the Claude Ruby SDK. I heard batch requests want plain hashes. Does that mean retyping the JSON schema for every class I've already defined?*

You heard right about hashes, but retyping isn't needed. The `params` of a Message Batch request don't take a `BaseTool` class or a `BaseModel` class, so neither can be dropped in directly. What goes into `params` has to be a hash.

To reuse an existing definition, call `.to_json_schema` on the class, which gives you its schema. With a class of your own named `WeatherReport`:

```ruby
schema = WeatherReport.to_json_schema
```

Use that schema in the hash you build for the request, then submit it through `client.messages.batches.create`.